**Building a dictionary of answers from a Claude batch**

An eval script needs each successful Batch API answer stored where it can be looked up by request label. In Python, start by printing the outcome counts, then fill a dictionary keyed by each request's `custom_id`, skipping any result whose type isn't `"succeeded"`.

```python
batch = client.messages.batches.retrieve(batch.id)
print(batch.request_counts)

answers = {}
for result in client.messages.batches.results(batch.id):
    if result.result.type == "succeeded":
        answers[result.custom_id] = result.result.message
```

The counts come from the batch returned by `client.messages.batches.retrieve`, and the answers come from looping over `client.messages.batches.results`.